A marketing intern has been told the team uses a Claude plugin for its founder's posts. She sees several skills with similar names and cannot tell where to begin.

The place to start is the skill called `content-studio`, which is the entry point for the TechWolf content-studio plugin. Its description gives three uses: understanding the workflow, picking the right content skill, and starting setup for a new author or repository. The first two match her problem. She can use it to learn how the work flows and to choose among skills such as `brainstorm-linkedin`, `write-linkedin-post` and `write-opinion`. If the team later adds a second author, the same entry-point skill is where setup for that person can begin.